Yuki, a mobile developer at a travel company, gets a message from IT: the organization's Owner has switched on a new way to sign in for the provider the company uses with Claude Code. She wants to know what to type and how to tell that she landed in the right organization.

This is Enterprise Admin Console sign-in. It is available when an Owner has turned it on for the organization's provider or gateway. Yuki runs this command in her shell:

```bash
claude auth login
```

In the browser, she selects her organization. To confirm the result, she looks in the terminal for `Signed in to the organization`. The sign-in also has a Claude Code version requirement, so her installed version has to meet it.